Daily numbers for the new projects experience do not come from the endpoint that covers classic project usage, since that one is limited to classic projects. An analyst in a Claude Enterprise organization who wants those daily figures calls a different route of the Claude Enterprise Analytics API, `GET /v1/organizations/analytics/projects`. Reporting at this route started on November 30, 2026, in beta for Claude Enterprise organizations.